**I turned on the setting that stops Claude Code from touching files outside my project, but there's one notes folder elsewhere that Claude still needs. How do I make an exception?**

Make that folder a working directory. The keys `permissions.blockReadsOutsideWorkingDirectories` and `permissions.blockWritesOutsideWorkingDirectories` only cause the file tools to refuse paths that lie outside the working directories, so once the folder is one of them, the block no longer covers it. You can add it with `--add-dir <path>` at startup, with `/add-dir` mid-session, or through `additionalDirectories` in a settings file. This works whichever of the two keys is `true`, and you can leave the key switched on for everything else.